A customer's earlier edits to a shopping plan are meant to survive later requests: revising one step leaves every other step untouched, and the updated plan is shown again afterward. The words add, buy or check out are the signal to put in whatever the customer named, be it the whole plan, one step or one item, followed by a one-line statement of what went in. Both instructions to Claude appear under the Change it heading of `planning-goals`, a shopping agent skill in Anthropic's anthropics/commerce-agents repository.